**Porkbun MCP server: usable at all without an API key?**

Partly. Two kinds of tools in the Porkbun MCP server work with no credentials: the documentation-search tools and the mock tools. Someone who has added the official Porkbun plugin from the Claude marketplace can therefore have an assistant search documentation or call the mock tools before supplying any key. The listing makes the no-credentials statement only about those two kinds of tools. For a fuller trial, it describes a separate option that does involve a key: a free, isolated sandbox key that a user can mint to rehearse the full lifecycle without spending money or touching a real registry.